The disabled form of `workflows` is how a `multiagent_20261001` agent in Claude Managed Agents (beta) is kept from using dynamic workflows, which this type otherwise enables by default.

```
workflows: {"type": "disabled"}
```

Use it when the user has said not to use workflows or has asked to keep the agent's cost down. The choice persists through later updates that omit `workflows`. One kind of update undoes it: sending `workflows: null` restores the enabled default.